**We already configured Claude Desktop in the Enterprise Admin Console. Can I just switch on sign-in from Claude Code, since the terminal has its own settings anyway?**

Review your saved values first. Claude Code follows some of the fields on the pages under **Organization settings > Desktop 3P**, so values that you saved for Claude Desktop also apply in the terminal once a developer signs in to your organization from Claude Code. Some of them change what developers can do, such as the **Model list** or **Allowed egress hosts**, and some change what you collect, such as the **OTLP endpoint**. Check that each value also works for developers before you turn on sign-in. Developers need Claude Code 2.1.336 or later, because earlier versions ignore the console or follow only part of it.